**Changing or archiving the operator service account**

The operator service account is the only account that can bill customers linked to your OAuth app in Linked billing, a Claude Platform beta feature. Once customers are linked, altering it can stop some or all billing as your app. Changing the operator to a different service account stops customers' OAuth tokens from billing. Archiving the account goes further and stops all billing as your app.